A translation platform gets a notice that its encryption key is being refused. The developer sends a test prompt, receives a normal reply and dismisses the notice as a false alarm. Less than an hour later, translations stop.

On the Claude API, Messages API requests can keep succeeding for up to 1 hour after a customer-managed encryption key stops working. A successful request therefore shows one of two things: the key works, or it broke less than an hour ago. After `external_key.failed` arrives from organization webhooks (beta), a test request that succeeds should be sent again an hour after that event.

A shorter lag runs the other way. Once the developer re-enables the key or restores Anthropic's access, a `cmek_key` error can persist for a few minutes, so an error right after the fix doesn't show that the fix failed.